**Q: I'm developing a mod locally and launch Claude Code interactively with `--plugin-dir`. Where should I watch for load errors or skipped hooks?**

Watch the transcript itself. An interactive session started with `--plugin-dir` hot-reloads a plugin directory, and in that kind of session Claude Code shows the line naming your mod as dim text in the transcript. The line covers cases such as a code error that blocks loading, a skipped hook, or a refusal by another mod.

The same applies to a session where hot reloading is on for mods that Claude wrote. Other session types differ: an interactive session that doesn't hot-reload sends the line to the debug log, and a non-interactive `claude -p` run has no transcript to show it in.